**Download helpers in the cookbook's `file_utils` module (Python)**

`file_utils` is a local Python module of the Claude Cookbook, used in its Skills tutorial (October 14, 2025) to retrieve files generated through the beta Skills feature. `extract_file_ids(response)` returns the file IDs in a response. `download_all_files` saves each file into an output directory with a filename prefix. `print_download_summary(results)` reports on the downloads.

```python
file_ids = extract_file_ids(excel_response)
if file_ids:
    results = download_all_files(
        client, excel_response, output_dir=str(OUTPUT_DIR), prefix="budget_"
    )
    print_download_summary(results)
```

Here `excel_response` comes from an `xlsx` skill request, and the workbook ends up at `outputs/budget_*.xlsx`.